After editing the code of a Python MCP (Model Context Protocol) server, a developer wants to see right away whether its tools behave as intended. The step that follows the code change is restarting the browser-based inspector; the tools can then be tested at once and their results verified. Repeating this cycle of change, restart, test and verify is the development loop with the Python MCP SDK's MCP Inspector.